**Claude Code SessionStart, `fork` matcher: what triggers it?**

The `fork` matcher fires when Claude Code creates a new session from an existing one. Four actions count:

- passing `--fork-session` together with `--resume` or `--continue`
- running `/fork`, which makes a background copy
- running `/branch`
- moving a conversation to the background

The first case is the one to watch. On their own, `--resume` and `--continue` match `resume`, but once `--fork-session` is added the session matches `fork` instead. If your `SessionStart` hook should react to both situations, it needs to cover both values. The hook's `source` input field reports `"fork"` in these cases.